To ask for a first draft of a specific clinic document, a student names the document type after the command. An eviction answer is requested as `eviction-answer`, an asylum declaration as `asylum-declaration`, and `demand-letter` is a further example of an accepted argument. A full request for a housing case looks like this:

```
/legal-clinic:draft eviction-answer
```

That command invokes the draft skill, which belongs to the legal-clinic plugin for law school clinics in Anthropic's claude-for-legal GitHub repository.